Rolling out new Claude Code managed settings to a device can replace the policy of Claude Desktop on 3P, and the sandbox is part of that policy. For this reason, an administrator who distributes a hook this way uses the procedure for adding a key to Claude Code managed settings on every device. Two steps come before that. The hook's definition goes under the `hooks` key of the managed settings, and its scripts are placed on the device out of users' reach for editing.